Two teams at a veterinary booking company share one Anthropic organization. The appointments team connected its own AWS KMS key to Claude, then noticed that nothing in the key policy stopped the marketing team's workspace from using the same key.

That is the starting behavior of customer-managed encryption keys (CMEK) on AWS KMS: the key policy from Anthropic's CMEK setup lets every workspace in the organization use the key. Narrowing it is optional and is done in AWS, with a key policy condition that names the allowed workspaces by compartment ID. Once the condition is in place, a workspace that isn't listed can't use the key.

The appointments team would list its own workspace's compartment ID and leave marketing's out. Each ID has to be in the policy before the key is attached to that workspace, and a key that already protects data needs one more policy statement.